**Routing workflows and the one-size-fits-all prompt**

A routing workflow, which categorizes input before choosing how Claude processes it, avoids the weakness of a one-size-fits-all prompt. Take a social media marketing tool that turns topics into video scripts. The topic "programming" should produce an educational script with clear definitions, examples and structured explanations. The topic "surfing" should produce an entertainment-focused script with engaging hooks and trendy language, not technical definitions. One generic prompt applied to both gives mediocre results that miss each topic's natural style.